**Worked example: a three-second delay at Capitec**

Anthropic's customer story on Capitec, the South African bank, uses one small fault to show how the bank's engineering has changed since it adopted Claude.

**The background.** Capitec's Group CIO, Andrew Baker, described how engineering time used to be spent, even after the bank rebuilt its systems on Amazon Web Services. "Seventy percent of our time was audits, support, uptime, what happened to this," he said. "And then we would try and do a day a week worth of product development."

**The fault.** Out of a billion messages in a day, one was delayed by three seconds. The story presents this as the kind of fault that the team would once have left alone.

**The investigation.** Such faults now get investigated. For the delayed message, Claude Code, Anthropic's coding agent, mapped the environment and found the cause.

**A related case.** Audits were on Baker's list of what consumed the team's time, and the story reports a change there too. Capitec's auditors now use Claude to query the bank's log systems, which hold its records of system activity. They do this themselves and no longer wait for an engineer to find the file.

**What the two cases show.** In the first, an investigation takes place that would previously have been skipped. In the second, a request that used to pass through an engineer goes directly from the auditor to Claude. Baker said of the work that the bank's engineering now reaches, "The stuff that we get to now, we couldn't have dreamt of getting to."